# Symptom guide: mistakes in an Entra app for the Claude Office add-in

An organization that registers its own Entra (Azure AD) app for the Claude Office add-in, as the claude-for-msft-365-install plugin in anthropics/financial-services describes, can trace these failures to specific settings.

**Sign-in fails with `AADSTS50011`.** Check for the redirect URI `brk-multihub://pivot.claude.ai` under the Single-page application (SPA) platform. The nested app authentication (NAA) broker in desktop Office and Outlook web depends on it. Excel, Word and PowerPoint on Office for the web don't inject the NAA bridge, so they use the SPA fallback `https://pivot.claude.ai/msal-redirect.html`.

**Every user sees a consent prompt, or is blocked.** The admin has not selected API permissions → Grant admin consent for the tenant, a step that all use cases require. Blocking occurs where user consent is disabled.

**JWT middleware rejects tokens whose `iss` has no `/v2.0`.** These are v1.0 access tokens, which also lack `preferred_username` and which most middleware refuses by default. An app that uses Expose an API must set `"accessTokenAcceptedVersion": 2` in its app Manifest.

**A US Gov backend rejects every request.** Its validator is probably pinned to `.com`. In US Gov deployments the issuer and the JWKS signing keys use `login.microsoftonline.us`, which also holds for any AWS OIDC identity provider in the chain. Admin consent there goes through `https://login.microsoftonline.us/<tenant-id>/adminconsent?client_id=<app-id>`.

**Keyless Foundry calls are not authorized.** Confirm that the user holds Cognitive Services User, the data-plane role for direct model inference. Neither Cognitive Services OpenAI User (OpenAI models only) nor Foundry User / Azure AI User (the renamed role for the agent and project plane) is the required role.